**Where should the httpx alias go in a pytest-httpx suite?**

*First time testing code that calls Claude. I read that `pytest-httpx` needs `httpx2.alias_httpx()` to see Anthropic Python SDK requests. I assume `conftest.py` is the place for setup like that?*

Not for this call. The SDK uses `httpx2`, a fork of `httpx`, and `alias_httpx()` makes `import httpx` resolve to `httpx2`. It has to run before anything imports `httpx`. The `pytest-httpx` and `respx` plugins import `httpx` first, so a call in `conftest.py` comes too late.

Create a module of your own, for example `early_alias.py`:

```python
import httpx2

httpx2.alias_httpx()
```

Then have `pytest` load that module first with `-p`:

```bash
python -m pytest -p early_alias
```